Once a vault holds the credentials for an MCP server's URL, a Claude Managed Agents (beta) session has to be told to use it, because the agent itself carries no authentication for the server. The link is made at session creation with the vault's ID, a value like `vlt_01ABC...`, and one or more vaults may be attached. Java code passes the ID to `.addVaultId(...)` on the Anthropic SDK's session builder.

```java
var params = SessionCreateParams.builder()
    .agent(agent.id())
    .environmentId(environment.id())
    .asyncTools(BetaManagedAgentsSessionAsyncToolsEnabledParams.builder().build())
    .addVaultId(vault.id())
    .build();
var session = client.beta().sessions().create(params);
```